**What will Enterprise Frontier Safeguards add to our bill? I'm also wondering if it lowers rate limits or makes Claude respond differently.**

Anthropic charges nothing for Enterprise Frontier Safeguards (EFS), its beta Zero Data Retention offering for eligible organizations. Turning it on leaves API pricing, rate limits, and model behavior as they were.

The cost to budget for comes from your cloud provider. EFS requires a bucket in your own cloud account, which receives encrypted prompts, responses, and model reasoning. Your provider bills for that storage in the usual way, and those charges include reads, writes, and data egress.